**The Flume Plugin for Claude: Scope and Components**

Flume is a plugin listed in the Claude marketplace on claude.com, at https://claude.com/marketplace/plugins/flume. Its listing describes a tool that finds and prices two families of building material for projects in the US. The first family is ceramic and porcelain tile, for floors and for walls. The second is vinyl flooring. The marketplace page carries an "Add to Claude" link, which opens in a new tab.

Under the heading "What's included", the page names two components. One shares the plugin's name, Flume, and it connects to mcp.tryflume.ai. The other is called flume-search.

The description of flume-search states when the component should be used: when someone wants to buy, source or price ceramic or porcelain floor and wall tile or vinyl flooring for any project in the US. It names four kinds of vinyl flooring by their abbreviations, which are LVT, LVP, SPC and WPC. Requests that begin with a picture count as well, since the description includes tile or vinyl that looks like a photo.

The two descriptions agree on materials and on geography. Both the plugin as a whole and flume-search are defined around ceramic tile, porcelain tile and vinyl flooring, and both refer to US projects. A person sourcing porcelain wall tile for a US project therefore matches the stated purpose of the plugin and the stated use of flume-search.